**Q: Freshservice plugin for Claude: tool names for tickets, agents, assets?**

For tickets, the Freshservice plugin in the Claude marketplace provides four tools: `createTicket`, `fetchTicket`, `updateTicket` and `fetchTickets`. Agents are covered by two tools, `fetchAgent` and `fetchAgents`. Assets have a single tool, `fetchAssets`. Among these three groups, only tickets have tools whose names start with create or update; the agent and asset tools on the list all start with fetch. Tickets and agents each come with a singular and a plural fetch tool, whereas assets appear only in the plural form.